**Q: Which files have to be in place before Step 4 of the clinical-trial-protocol skill (anthropics/healthcare) can run?**

Six are listed as required for Step 4, the step that writes protocol Sections 8-11:

- `waypoints/intervention_metadata.json`, which needs the `protocol_template` field set in Step 2
- `waypoints/01_clinical_research_summary.json`
- `waypoints/02_protocol_foundation.md`, holding Sections 1-5 from Step 2
- `waypoints/03_protocol_intervention.md`, holding Sections 6-7 from Step 3
- `waypoints/02_protocol_metadata.json`, where step_3_status has to read "completed"
- `scripts/sample_size_calculator.py`, the script used for the sample size calculation

Two of these carry conditions on their contents as well as their existence: the intervention metadata must include the template field, and the protocol metadata must record Step 3 as finished.